**knowledge-synthesis skill: medium result sets**

Knowledge-synthesis, a skill in the enterprise-search plugin of Anthropic's knowledge-work-plugins repository, calls 5-15 search results a medium result set. Its direction to Claude for this size is to group the results by theme and summarize each group, under an overall answer. The template is:

```
[Overall answer]

Theme 1: [summary of related results]
Theme 2: [summary of related results]

Key sources: [top 3-5 most relevant sources]
Full results: [count] items found across [sources]
```